**Can someone show me a curl command to fetch an External Storage?**

*I'm pretty new to this. I have an API key and the ID of our External Storage, and I just want to see the record from my terminal.*

With your key in `ANTHROPIC_API_KEY` and the ID (it starts with `estrg_`) in `EXTERNAL_STORAGE_ID`, this calls the Claude API's beta Get External Storage endpoint:

```bash
curl https://api.anthropic.com/v1/organizations/external_storage/$EXTERNAL_STORAGE_ID \
    -H 'anthropic-version: 2026-10-21' \
    -H 'anthropic-beta: efs-2026-10-01' \
    -H "Authorization: Bearer $ANTHROPIC_API_KEY"
```

The key travels as a Bearer token in the `Authorization` header. A successful call returns a `BetaExternalStorage` object describing the bucket in your organization's own cloud account. Claude Platform on AWS uses a different host and AWS SigV4 signing instead.